A technical writer, Yuki, heard about a plugin from a coworker. She'd like to read about it first, and install it straight away if it looks right, all without leaving her Claude Code session.

`/plugin install` (alias `i`) covers each step in an interactive terminal session, and what it does depends on the argument:

```text
/plugin install
/plugin install formatter
/plugin install formatter@your-marketplace
```

With no argument, it opens the plugin panel's **Discover** tab for browsing. Given only a name, it opens that plugin's details in the **Discover** tab, which suits Yuki's wish to look first. The qualified `name@marketplace` form, which also names the source the plugin comes from, installs the plugin at user scope on Claude Code v2.1.339 or later.